**Retrieving what happened in a Managed Agents session**

To read back the events of a Managed Agents session on the Claude API, an application places the session's identifier in the URL path as `session_id` (a string) and sends a GET request. What comes back is an array named `data`, sorted by each event's `processed_at` timestamp, and every entry in it is a `BetaManagedAgentsSessionEvent`. The beta endpoint that does this is called List Events, and its route is `GET /v1/sessions/{session_id}/events`.